**A colleague quoted 2.5% for cache reads, but Claude Haiku 5.5 seems to charge more than that. Who's right?**

You may both be right, about different models. A cache read, which reuses content stored by prompt caching, is priced as a share of the model's base input price, and that share isn't uniform.

On Claude Haiku 5.5 the share is 10%. The 2.5% your colleague mentioned applies to Claude Fable 5.2, Claude Fable 5.1, Claude Mythos 5.2, and Claude Mythos 5.1. A third group sits at 5%: Claude Opus 5.6, Claude Opus 5.5, Claude Sonnet 5.6, and Claude Sonnet 5.5.

Each percentage applies to that model's own base input price, so work out the dollar amount per model when comparing.